After moving a hotel chain's reporting service to a new container, an engineer sees every request for Claude activity come back as 404. The URL looks right, and a missing credential seems unlikely because that "should" produce a 401. In fact, the environment variable holding the key was never copied over.

On the Claude Compliance API, a request that carries no key, or a key of another type, returns a 404 ("Request not authenticated") rather than a 401. This holds on every endpoint except organization settings and Security posture. The 401 is what comes back when a Compliance Access Key (`sk-ant-api01-...`) or Admin API key (`sk-ant-admin01-...`) is sent but does not authenticate.

The engineer should therefore confirm that the `x-api-key` header is actually being sent and that it holds one of those two key types. Error handling that treats each 404 as a deleted resource would misread this response.